SCIM provisioning lets OneLogin create, update and delete users in Claude, and it is available on Enterprise plans and eligible Console organizations only. In the Claude app in OneLogin, open the Provisioning tab and turn on Enable provisioning. Enter the SCIM Base URL and Bearer Token from the WorkOS setup flow in the Claude organization's settings, then enable Create user, Delete user, and Update user. In Entitlements, map the email attribute to the same OneLogin field used for SAML, since SAML and SCIM must send the same email value. Click "Save".